A Linux app built on the Zoom Video SDK can receive raw audio in two forms, mixed or separated by user. Both arrive through callbacks that the app overrides in `IZoomVideoSDKDelegate`, as the Zoom plugin's guide shows. Mixed audio comes to `onMixedAudioRawDataReceived(AudioRawData* data)`, while audio for an individual user, together with that user's object, comes to `onOneWayAudioRawDataReceived`.

```cpp
void onOneWayAudioRawDataReceived(AudioRawData* data, IZoomVideoSDKUser* user) override {
    // Per-user audio
}
```